An HR analyst has long charted conversations and Cowork sessions for an onboarding skill. Colleagues now use Cowork's features inside claude.ai chat, and he isn't sure the new numbers count the same things.

They do. In the Claude API's Get Skill Usage response (`GET /v1/organizations/analytics/skills`, Claude Enterprise plan, `read:analytics` API key), `chat_cowork_unified_metrics` covers activity recorded while members had Chat and Cowork unified turned on. Its `chat.distinct_conversation_skill_used_count` is the same measure as `chat_metrics.distinct_conversation_skill_used_count`, a count of distinct conversations. Its `sessions.distinct_session_skill_used_count` is the same measure as `cowork_metrics.distinct_session_skill_used_count`, a count of distinct Cowork sessions.

He can plot each next to its counterpart. Both are approximate in date-range mode, with typical error under 2%, and null on aggregated rows where a distinct count cannot be computed. Where Chat and Cowork unified is not available, the whole object is omitted.